**What `/mnt/c/Users`, `/Volumes/USB` and `/System/Volumes/Data` have in common**

A recursive `rm` or a `/*` removal aimed at `/mnt/c/Users`, `/Volumes/USB` or `/System/Volumes/Data` gets extra scrutiny from Claude Code on macOS, Linux and WSL. The first matches `/mnt/<letter>/<name>`, a shape used beneath one-letter mounts like WSL's `/mnt/c`, and `/mnt/<name>` is covered too. The second matches `/Volumes/<drive>`, listed alongside `/Volumes/<drive>/<name>`. The third matches `/System/Volumes/<volume>`, listed with `/System/Volumes` and `/System/Volumes/<volume>/<name>`. No placeholder spans more than a single path segment. These shapes are among those that trigger the mounted drive prompt.